**Q: Our backend has a nice `Conversation` model with `Turn` objects, and we generate the request body from it on each call. Is that pattern fine for Claude Fable 5.2?**

It puts earlier reasoning at risk. Claude Fable 5.2 uses preserved thinking on the Claude API: each `thinking` block's `signature` records the `system` prompt, `tools` and messages that came before it, and the API checks that record when the transcript comes back. A history regenerated from your own classes may not match. Save the `messages` array exactly as you sent it and the assistant content exactly as you received it, then replay those stored wire bytes on later requests. The conversation you send should never be rebuilt from the domain model. A mismatch either drops the reasoning after the change (`drop_block`) or fails the request (`error`).